After letting his team run Claude Code in auto mode, engineering manager Luc wants to know how often the automatic review approves or stops a call. His logs mostly show `source` as `"config"`, which covers many kinds of unprompted decisions.

Claude Code v2.1.301 or later adds `classifier_verdict` to the OpenTelemetry event `claude_code.tool_decision`. It records the auto mode classifier's verdict for the call, or why Claude Code denied the call when no verdict came. The values are `"allow"` (approved), `"block"` (blocked), `"no_verdict"` (the check gave nothing usable) and `"unavailable"` (the classifier request failed).

Luc may also see the attribute on plan mode calls, when the classifier reviews commands in plan mode. It is not on every event: it is absent, for example, when an allow or deny permission rule decided the call, or when auto mode approved it without asking the classifier.